**`permissions.blockWritesOutsideWorkingDirectories` in Claude Code**

When `permissions.blockWritesOutsideWorkingDirectories` is on, Claude Code refuses a file write to any path outside the session's working directories. The refusal holds in every permission mode. If Claude shouldn't write to that path, nothing needs doing. The failed tool call can return this message:

```text
<path> is outside <dirs>; the permissions.blockWritesOutsideWorkingDirectories setting blocks writes outside the working directories. Ask the user to add the directory with /add-dir, or to remove that setting and restart Claude Code.
```